Starting a new agent session at recurring times is something Claude Managed Agents (beta) can handle on a cron schedule. Each firing of that schedule creates a session for the agent, so a weekly schedule creates one on each weekly firing. The resource that holds this recurring arrangement is the scheduled deployment, and you can recognize one by an ID that begins with `depl_`.